**Oops. I turned off the Compliance API in Claude Console by mistake this morning. Did I just destroy months of events?**

You didn't. Disabling the Compliance API doesn't delete anything that had already been recorded, so those months of events are still there. Turn it back on and recording resumes.

What you have lost is limited to the hours since this morning: activity that wasn't recorded while the Compliance API was off can't be recovered later, which is a good reason to re-enable it promptly. Expect to see your own changes in the Activity Feed, too. Turning the setting off and turning it back on in Claude Console are each recorded as an `org_compliance_api_settings_updated` activity.